A systems administrator at a retail chain must explain to leadership what his team will actually build before staff can hand tasks to Claude. Leadership asked three questions: who gets to assign work, what Claude can work with, and how anyone will know what is going on.

Those questions match the technical setup phase of an enterprise Claude Cowork deployment. Cowork is the product in which Claude executes multi-step knowledge work on a user's behalf, so the setup builds delegation infrastructure in three parts:

- **Identity controls** gate who can delegate work to Claude.
- **Connectors**, which link Claude to apps, services, and data sources such as Slack, Google Workspace, and M365, give Claude the tools to do that work.
- **Observability** lets admins see what is happening.

He can present his plan under these three headings, each answering one of leadership's questions.